**Decision guide: what to ask of the Clinical Trial Protocol skill, and what to take elsewhere**

The Clinical Trial Protocol skill (`skills/clinical-trial-protocol`) is a Claude Code skill in the Claude for Healthcare plugin of anthropics/healthcare. These questions separate the tasks it covers from those its README assigns to professionals.

**Is a draft protocol needed for a medical device or a drug (phase 2 or 3)?** The skill generates one, working from NIH/FDA guidelines and from research on similar trials.

**Are recommendations grounded in earlier trials and agency guidance wanted?** The skill's recommendations are research-driven, and they draw on ClinicalTrials.gov and FDA guidance documents.

**Is a sample size figure needed?** The skill offers interactive sample size calculation, a form of statistical power analysis. If the figure is to be used in an actual study, a biostatistician must first review and validate it.

**Is an official ruling needed?** The skill cannot give one. Its protocols are preliminary only and do not constitute an official determination or approval by the FDA or by an IRB (institutional review board).

**Is medical, legal or regulatory advice needed?** The README says that generated protocols are none of these. They do not stand in for a professional biostatistician's review, for FDA Pre-Submission meetings or for legal review.

**Can an experienced team skip consultation?** The README states no exception. It treats consultation with clinical trial experts, biostatisticians and regulatory affairs specialists as essential, since a protocol is a complex, high-stakes document that calls on expertise from multiple disciplines.